**Q: I rewrote our system prompt last night and the Claude responses feel better. Is there a way to actually know?**

That is the question an eval exists to answer. An eval measures whether a Claude app is working: it runs the app on a set of input examples and grades each output. The need for one typically appears when something is about to change and you have to know whether the change helped. A prompt rewrite like yours is one of the classic triggers, along with migrating to a new model and adding a tool.

With inputs you care about and grades you agree with, you have a measurement to look at in place of an impression. The `/claude-api build-eval` command in the `claude-api` skill is built for this situation.